When a 30-day content brief could draw on how fast each SKU sells, how product variants perform, or product images that pass straight into downstream asset generation, the data comes from Shopify. Subscription and recurring revenue, where it is relevant to the business, comes from Stripe. Both appear as extra sources in the content-strategy skill of Anthropic's Small Business plugin (repository anthropics/knowledge-work-plugins), which directs Claude to read `reference/v2_sources.md` for how they map.